**Briefing: the endpoint, secrets and OAuth for an MCP server on Cloudflare Workers**

This briefing summarises guidance from `build-mcp-server`, a skill in Anthropic's mcp-server-dev plugin, on how an MCP (Model Context Protocol) server hosted on Cloudflare Workers is reached and protected.

**Endpoint.** The scaffold answers on one path. `MyMCP` is the server class, built on Cloudflare's `McpAgent` wrapper, and the `fetch(request, env, ctx)` handler of the Worker's default export contains this logic:

```typescript
const url = new URL(request.url);
if (url.pathname === "/mcp") {
  return MyMCP.serve("/mcp").fetch(request, env, ctx);
}
return new Response("Not found", { status: 404 });
```

Anything other than `/mcp` gets a 404.

**Addresses.** During development, `npx wrangler dev` makes the server available at `http://localhost:8787/mcp`. Running `npx wrangler deploy` publishes it and prints a live URL shaped like `https://my-mcp-server.<account>.workers.dev/mcp`, where `my-mcp-server` is the sample project name. Users paste the printed URL into Claude.

**Upstream credentials.** An API key for a service that the server calls is stored with `npx wrangler secret put UPSTREAM_API_KEY`. The code reads it as `env.UPSTREAM_API_KEY` from within the class's `init()` method.

**Authorization.** To gate `/mcp` behind a token check, Cloudflare provides `@cloudflare/workers-oauth-provider`. It is a drop-in that wraps the `McpAgent` and covers the OAuth authorization server's duties, namely the endpoints for the CIMD and DCR auth flows, the issuing of tokens and the consent UI. For a wired-up example, the skill points to Cloudflare's `cloudflare/ai/demos/remote-mcp-github-oauth` template, and for protocol details to its own `auth.md`.